"We use AWS Cognito for all authentication" is a sample statement describing a security architecture, and "k8s resource limits prevent DOS" is a sample reason for excluding a pattern from findings. The first illustrates the advice to be specific about architecture, and the second illustrates the advice to record why an exclusion exists. Both examples come from the best practices for custom false positive filtering instructions in the documentation of the Claude Code Security Reviewer GitHub Action.